# Lab exercise: detect week-over-week jumps in member spend

**Goal.** Find Claude Enterprise members whose spend rose sharply from one week to the next, using the cost endpoint of the Usage and Cost Analytics API through the Python SDK.

**Part 1: collect two weeks of daily cost.**

```python
client = anthropic.Anthropic()

cost_rows = client.beta.organization.analytics.cost.list(
    starting_at="2026-06-09T00:00:00Z",
    ending_at="2026-06-23T00:00:00Z",
    time_bucket_width="1d",
    actor_types=["user_actor"],
    group_by=["actor"],
    limit=1000,
)

for cost_row in cost_rows:
    actor = cost_row.group.actor
    if actor is not None and actor.type == "user_actor":
        print(f"{actor.user_id} {cost_row.starting_at}: {cost_row.cost.amount}")
```

Setting `time_bucket_width="1d"` produces a row per member for every day on which that member had usage, and the row's `starting_at` dates it. Read all pages so that every series is complete. The `if` guard confirms that the actor is present and is a user before `actor.user_id` is read. Rows also offer `group.actor.email_address`, and `cost.amount` is in minor units of `cost.currency`.

**Part 2: compare the weeks.** Group by `group.actor.user_id`, then total the latest 7 days and the 7 days before them. Flag anyone whose recent total exceeds the earlier one by the multiple you choose. With a multiple of three, a member who went from 4,000 to 14,000 cents is flagged, and one who went from 4,000 to 9,000 is not.

**Part 3: exclude the unfinished day.** Recent cost figures can still change, and the final day might be partial. To drop it, shift both `starting_at` and `ending_at` back by 1 day and rerun.

**Part 4: respond.** Contact each flagged member, or adjust the cap through the Spend Limits API (Claude Enterprise only) with `POST /v1/organizations/spend_limits`.